Having the required permissions is the condition under which an AI assistant can query, analyze and manage data and analytics resources through Zoho's connector in the Claude marketplace. The listing states it this way: "With the required permissions, it can query, analyze, and manage data and analytics resources." The subject of that sentence is the Zoho Analytics MCP connector, offered on the page titled Zoho Analytics Cloud.